**Does CLAUDE_CODE_SEND_FEEDBACK still do anything?**

*Q: I'm cleaning up an old dotfiles repo and found `export CLAUDE_CODE_SEND_FEEDBACK=...` in my `.zshrc`. Is that still a valid Claude Code setting, and should I keep it?*

A: You can delete that line. `CLAUDE_CODE_SEND_FEEDBACK` was removed from Claude Code on December 7, 2026. The environment variable existed to control the Claude-drafted feedback feature, and that feature was removed on the same date, together with the variable. If you also copied the setting into the `env` block of a Claude Code `settings.json` file, you can drop it from there as well, since the feature it governed is gone.